Anthropic's sweep program for the Python SDK changes one thing per call: `effort`, the setting for how many tokens Claude spends on a response. Model, `max_tokens` and prompt stay fixed, and `time.monotonic()` times each request. Delete any level that your model lacks.

```python
client = anthropic.Anthropic()

prompt = (
    "A team of 6 engineers runs a monolith with 40 deploys a "
    "week. Should they split it into microservices? Give a "
    "recommendation in under 200 words."
)

for effort in ("low", "medium", "high", "xhigh", "max"):
    started = time.monotonic()
    response = client.messages.create(
        model="claude-opus-5-6",
        max_tokens=16000,
        output_config={"effort": effort},
        messages=[{"role": "user", "content": prompt}],
    )
    seconds = time.monotonic() - started
    details = response.usage.output_tokens_details
    thinking = details.thinking_tokens if details else 0
    output = response.usage.output_tokens
    print(f"{effort}: {output} output, {thinking} thinking, {seconds:.1f}s")
```